Sofia supports a sales operations team and has been asked for a simple list of which outside tool servers each Claude agent is attached to, with addresses. She had planned to ask each developer by email.

The agent object from the Claude API's Managed Agents beta holds this list. In Anthropic's sample response for Create Agent (`POST /v1/agents`, sent with the required `anthropic-beta: managed-agents-2026-04-01` header), the `mcp_servers` array describes the agent's MCP servers. Every entry has three keys: a `name`, a `type` set to `"url"`, and the `url` itself.

```json
"mcp_servers": [
  {
    "name": "example-mcp",
    "type": "url",
    "url": "https://example-server.modelcontextprotocol.io/sse"
  }
]
```

Sofia's script loops over the array in each saved creation response and prints `name` and `url` as two columns.